**Worked example: one user's timeline after Dispatch was retired**

Anthropic's Claude changelog announced on December 11, 2026 that Dispatch, a feature in Claude Cowork, was retired for everyone. The entry was tagged as a deprecation on the Claude Desktop surface. The hypothetical case below follows a user named Priya, who had used Dispatch with her laptop.

**December 11, 2026.** Suppose Priya's retirement notice appears on the same day as the changelog entry. That date matters, because Anthropic ties the deadline for saving Dispatch data to each user's notice: the save options remain for at least 30 days after the notice appeared.

**The following days.** Priya wants to continue working from her phone. Anthropic directs people in her position to Cowork in the cloud or to Projects (beta) on eligible plans. She chooses Cowork in the cloud.

**Before the window closes.** Thirty days from December 11, 2026 is January 10, 2027, so in this example the options are available at least until then. The 30 days are a minimum, and Anthropic describes the period as limited. Priya also owns a second computer, but she goes to the laptop, because the instruction is to use the computer that was used with Dispatch. There she opens the Claude Desktop app, goes to Settings > Desktop app, and saves her Dispatch data.

Had her notice appeared on a different date, the minimum window would be counted from that date.